Mio, a university student in Sapporo, subscribes to Claude to help with her studies and hobbies. She has read that companies can get the tax on their Anthropic bills credited, and she would like to do the same for her own subscription.

That credit is not open to her. Anthropic adds Japan's 10% consumption tax (JCT) to all plan prices for Japanese customers from April 1, 2026. Input tax credits are available to corporate customers that are subject to consumption tax and use Anthropic's qualified invoices. Individual customers, who use the service for personal purposes, cannot receive input tax credits and are responsible for the consumption tax themselves. Other services in Japan work the same way. Mio's cost is her plan price plus the 10% tax.